When a developer joins, onboarding them means adding them to the organization's identity provider, and when a developer leaves, offboarding means removing them from it. This is how onboarding and offboarding work for Claude Code deployments on Amazon Bedrock, Google Cloud, or Microsoft Foundry that are managed through Anthropic's self-hosted control plane, the Claude apps gateway.